# Decision Guide: Which Example Plugin Shows What You Need?

The file `references/example-plugins.md` belongs to the create-cowork-plugin skill, in the cowork-plugin-management plugin of Anthropic's knowledge-work-plugins GitHub repository. It presents three complete plugin structures to use as templates during the skill's Phase 4, when the plugin is implemented. The questions below match a need to a template.

**Is one skill enough?** The minimal template fits, since it has a single skill.

**Does the plugin need to hold reference knowledge?** The `coding-standards` skill in the standard template, `code-quality`, is the example of a domain-knowledge skill. Its YAML frontmatter, the block of fields that opens `SKILL.md`, describes topics the user might ask about and records a version under `metadata`:

```yaml
---
name: coding-standards
description: >
  This skill should be used when the user asks about "coding standards",
  "style guide", "naming conventions", "code formatting rules", or needs
  guidance on project-specific code quality expectations.
metadata:
  version: "0.1.0"
---
```

The body gives core rules and an import order. The full style rules by language are in `references/style-rules.md`, linked from a heading called "Additional Resources".

**Does it need an external service?** The standard template pairs skills with MCP, configured in a `.mcp.json` file that lists servers under `mcpServers`. In `code-quality`, the service is GitHub, reached through an entry of type `http`:

```json
{
  "mcpServers": {
    "github": {
      "type": "http",
      "url": "https://api.githubcopilot.com/mcp/"
    }
  }
}
```

**Does it need agents or hooks as well?** Only the full-featured template includes them, alongside skills and MCP.